JAKALA spent more than a decade developing hundreds of AI/ML models in-house, among them propensity models, segmentation, marketing mix modeling, geospatial analytics, and recommendation systems. Scaling that work into one repeatable delivery model across regulated industries required a reasoning engine that enterprise customers could trust. In Anthropic's case study, Marco Di Dio Roccazzella, Global Managing Director of JAKALA's Data and AI Business Line, said the bottleneck was not model availability: "It was model trustworthiness inside multi-step agentic workflows at enterprise scale."